Product Legal is a plugin listed in the Claude marketplace. According to its listing, it does four jobs. It reviews product launches against the user's risk calibration, which the plugin learns during its cold-start interview. It answers "is this a problem?" questions in minutes. Marketing copy is checked for claims that need substantiation. The plugin also flags upcoming launches that need legal review before anyone asks for it.